"Every corporate system, reachable through Claude" was the goal stated by Chief Information & Security Officer Ravi Soin, who named MCP as the way to reach it. Work toward that goal included increasing internal connectors from five to more than 20 and bringing the company's MCP server closer to matching what users can do in the product itself. Agent-first workflows were also being deepened across 52 engineering teams. These were the plans described by Smartsheet, the work management software company.